**Q: Deliverable from the financial modeling step of initiating-coverage? Format and tabs, please.**

The deliverable is an Excel financial model saved as an .xlsx file. Task 2 (Financial Modeling) of the initiating-coverage skill, part of the equity-research plugin in Anthropic's anthropics/financial-services repository, specifies six essential tabs for it:

1. Revenue Model
2. Income Statement
3. Cash Flow Statement
4. Balance Sheet
5. Scenarios
6. DCF Inputs

Three of the six are the core financial statements, and they hold historical actuals followed by projected years. The other three are the revenue build, the scenarios and the inputs for a discounted cash flow (DCF) valuation.